**Server certificate check: first step of adding a tunnel route**

The server certificate check opens the procedure for adding a route to a Claude Enterprise MCP tunnel. A route comes with a new hostname, and the certificate on the tunnel stack's proxy has to cover it. The check has two outcomes. If the certificate is a wildcard, like the one from the setup component, the hostname is covered. If it is any other kind, renew it with a certificate that covers the new hostname as well.